An M5StickC Plus board is what a maker needs to run Anthropic's desk pet firmware for Claude without changes. The reason is a dependency: the display, IMU and button drivers come from the M5StickCPlus library. A maker with another pin layout needs a fork that replaces those drivers. The code in question is the ESP32, Arduino-framework firmware in the GitHub repository anthropics/claude-desktop-buddy.